**How an organization gets the new Claude Console layout**

No switch or opt-in step is needed to get the grouped sidebar and top bar: opening the Claude Console is enough to see them. Whether an organization is self-serve or sales-managed makes no difference, since both kinds already have the update. Anthropic's changelog states that this update, the Claude Console's new navigation, is on for all Claude Console organizations.